**The Agent Skills runtime environment**

The runtime environment for Agent Skills is a code execution environment that offers filesystem access, bash commands and code execution. Claude reaches a Skill's content in stages. At startup, the `name` and `description` from the YAML frontmatter of all Skills are loaded into the system prompt. `SKILL.md` (the Skill's main instruction file) and any other files are read later, on demand, when Claude opens them from the filesystem with bash Read tools.